# Path and method patterns in the Claude API beta reference

Several resource families in the Claude API beta reference share one layout. A `GET` on the collection path lists resources, and a `GET` on a path ending in an ID fetches one. Where a resource can be updated, the update is a `POST` to that same ID path.

Models show the two read operations. `GET /v1/models` lists the available models, and `GET /v1/models/{model_id}` gets a specific one.

Agents add write operations. `POST /v1/agents` creates an agent and `GET /v1/agents` lists agents. The path `/v1/agents/{agent_id}` gets an agent under `GET` and updates it under `POST`. Two sub-paths extend the family: `POST /v1/agents/{agent_id}/archive` archives the agent, and `GET /v1/agents/{agent_id}/versions` lists its versions.

Environments repeat the arrangement. A new environment with a specified configuration comes from `POST /v1/environments`, while `GET /v1/environments` lists environments with pagination support. On `/v1/environments/{environment_id}`, `GET` retrieves the environment by ID and `POST` updates its existing configuration.

Work items are nested under their environment. `GET /v1/environments/{environment_id}/work` lists the work items in an environment. One level deeper, `GET /v1/environments/{environment_id}/work/{work_id}` returns detailed information about a specific item, and a `POST` to that path updates the item's metadata with merge semantics.

For agents, environments and work items alike, the HTTP method separates a read from an update, because both use an identical path.